Registration first, Claude API calls second: that is the order for OpenTelemetry tracing with the Anthropic PHP SDK. Any SDK call meant to be traced must run once the tracer provider is already registered. To register a provider globally, PHP code starts a builder on `OpenTelemetry\SDK\Sdk`, sets the provider and a propagator, and closes the chain with `buildAndRegisterGlobal()`.

```php
Sdk::builder()
    ->setTracerProvider($tracerProvider)
    ->setPropagator(TraceContextPropagator::getInstance())
    ->buildAndRegisterGlobal();

$client = new Client();
$message = $client->messages->create(
    maxTokens: 1024,
    messages: [['role' => 'user', 'content' => 'Hello, Claude']],
    model: 'claude-opus-5-6',
);
```